An offboarding script at a marketing agency removes departing staff from Claude and marks the job done. Months later, a developer tidying the inventory finds extensions written by people who left long ago.

This is expected in a Claude Enterprise organization. Removing a member leaves their plugins in place: the Plugins API still lists them under that member's `user_id`, and the `owner_user_id` filter still finds them. Deleting the account is no dependable cleanup either, since the plugins can remain afterward.

The agency adds an explicit step instead. With an Enterprise Admin API key holding `read:plugins` and `write:plugins`, the script lists plugins through `GET /v1/organizations/plugins` filtered by `owner_user_id` and reviews their details and files. It then calls `DELETE /v1/organizations/plugins/{plugin_id}` on unwanted ones. Deletion of a member-owned plugin works when its marketplace is `manual`, meaning upload-based.